Claude Design creates visual work as artifacts, the outputs that open in a window beside a Claude conversation. It makes landing pages, one-pagers, product mockups and interface prototypes. A user can bring in their design system so that drafts come back in their brand, and can edit directly on the canvas by dragging, resizing and aligning anything. Claude Design is for paid plans, and on Team and Enterprise plans the admin must have it turned on. Direct editing happens on desktop or web.